Claude model tiers, such as Opus, Sonnet and Haiku, all include multilingual support, so choosing among them for multilingual work means balancing three factors: multilingual quality, cost, and latency. Comparing the tiers in the Claude Platform Models overview helps a developer find that balance. The Global-MMLU scores published for Claude (from a benchmark covering 42 languages) do not settle the choice. Each score is a percentage of the same model's English score, so the figures are meant for comparing languages within one model and not for ranking models.